Async tools on the Claude Messages API let a slow tool call's result arrive later, but the API itself doesn't manage the wait. It holds no connection open, measures no timeout, and gives no report of which calls are running. Its only knowledge of a call's state comes from reading the conversation. Four jobs therefore belong to the application: running the work, keeping track of the running calls, doing the waiting, and sending each result when it's ready. The feature is available on select models, such as Claude Opus 5.